Calling `messages/count_tokens` on the Claude API tells a developer how many input tokens a message holds before that message goes to Claude. The method takes the structured inputs used to create a message and replies with a total. That total is an estimate, and it supports three decisions: staying ahead of rate limits and costs, routing a request to a suitable model, and tuning a prompt until it reaches a specific length.